Owner and primary owner are the only roles that can change the IP allowlist in a Claude Enterprise organization. Admins there lack that ability. The list, part of the beta IP allowlisting feature, restricts access to covered apps to specific IP ranges, and it covers the whole organization, owners included. In lockout recovery steps for Claude Enterprise, read "admin or owner" as an owner or primary owner.